A tool call in a Claude Managed Agents session may already be waiting for a decision when the client reconnects. Its event is then part of the history, and a loop that skips seen IDs would pass over it on the live stream. The client therefore checks past events for tool calls that have neither a confirmation nor a result and answers those that are paused, alongside new paused calls. The marker to look for is an evaluated permission of `ask`, which the Anthropic Java SDK (sessions under `client.beta()`) represents as `BetaManagedAgentsAgentEvaluatedPermission.ASK` and returns from `evaluatedPermission()` as an `Optional`.